**Larger floors and ambiguous labels**

Above roughly 12 machines, a floor plan is confirmed zone by zone, with each zone shown, approved and saved before the next. Any zone still awaiting an answer keeps the status `proposed`, and no figures are drawn for it. Approval never reaches rows the user has not seen, even after a general "looks good". A label like `Puma 3`, which might mean `DOOSAN-PUMA-03` or `DOOSAN-PUMA-07`, gets a question instead of a proposal. These approval rules, a yes per match or per zone, come from the floor-view setup in Claude for Manufacturing.